A platform administrator at an engineering firm keeps a record of every add-on his colleagues use with Claude. For each one he notes whether any part runs at set moments, and which moments those are.

For Automation Anywhere Code, the Claude marketplace plugin that builds, runs, tests and maintains Automation Anywhere solutions, the listing shows four hooks, meaning parts that run when a particular event occurs. PreToolUse runs before a tool call. SessionStart runs when a session starts. Stop runs when Claude finishes responding. UserPromptSubmit runs when a prompt is submitted.

His entry therefore has four trigger points: the start of a session, the submission of a prompt, the moment before a tool call, and the end of Claude's response. He records the hooks separately from the plugin's four skills, which are build, explain, improve and onboarding.